**Q: Something's off with my Claude Code setup and it doesn't match any known problem I've read about. Where do I even start?**

Begin with two commands inside Claude Code. Run `/doctor` for a setup checkup: it performs an automated check of your installation, settings, extensions, and context usage, and it proposes fixes that it can apply after you confirm. Then run `/mcp` to check the status of your MCP (Model Context Protocol) servers.

Both are slash commands, so they need a running session. If `claude` won't start at all, run `claude doctor` from your shell instead. When neither check explains the problem, `/feedback` reports it to Anthropic.